**Worked example: making a Koko safety plan after dismissing Claude's banner**

Dana has had thoughts of self-harm in the past. During a conversation with Claude, a crisis support banner appeared with helplines and a safety plan tool, and she dismissed it. An hour later she feels a little steadier and wants to make the plan.

**Reaching the tool.** Once the banner has been seen, it does not appear again for about two hours. Dana has no need to wait, because a safety plan can always be made on Koko's website and a helpline can always be found at claude.findahelpline.com.

**Checking the fit.** A safety plan can help anyone, and it is especially useful for people who have experienced thoughts of suicide or self-harm. It is best made when a person feels a little steadier, so that it is ready to return to when things get harder. Dana's timing suits it.

**Making the plan.** Koko, a nonprofit that builds free, anonymous mental health tools, provides the tool. Dana needs no account and pays nothing for the service. The tool guides her one step at a time for about five minutes, and she decides what goes in.

**The result.** She ends up with a short, personal guide. It helps her recognize her own warning signs and lists things that help her cope, people she can reach out to, and ways to make her surroundings safer.

**If the situation were different.** A safety plan does not replace crisis support. If Dana were in crisis or thinking about hurting herself right now, the right step would be a helpline at claude.findahelpline.com, or emergency services if she were in immediate danger.